**Q: I've always treated 429 from the Claude API as "wait a bit and try again". Since this morning my worker has retried for hours and still gets 429. Isn't every 429 temporary?**

No. The Claude API also answers with a 429 `rate_limit_error` when your organization reaches the monthly spend cap of its usage tier, and that case behaves differently from exceeding a per-minute limit. A spend-cap 429 comes without a `retry-after` header, and retries keep failing until access resumes. Backing off for a few more seconds will not clear it.

Look at one of the failing responses and check whether `retry-after` is missing. On the Messages API you can confirm the cause directly: `error.details.error_code` is `enforced_spend_limit_reached`. Have your worker stop retrying when it sees that code.